**I'm new to this. Once my MCP client knows which authorization server to use, how does it learn that server's endpoints? Is there a standard for it?**

Yes. The standard is RFC 8414, Authorization Server Metadata, and authorization in the Model Context Protocol (MCP) builds on it. The authorization server is the service that authenticates the user and issues access tokens. In the OAuth flow for HTTP-based transports, the client sends a GET request for that server's metadata and receives its endpoints and capabilities. OpenID Connect Discovery 1.0 is the alternative to RFC 8414.

If a client refuses to start the flow, check two fields in this metadata. `code_challenge_methods_supported` should be present, since some clients won't connect without it, and `issuer` should match the MCP server's Protected Resource Metadata document.